The claude-automation-recommender skill, part of the claude-code-setup plugin in the anthropics/claude-plugins-official repository, ties four PostToolUse hook recommendations to signals it finds in a codebase. A hook in Claude Code is an automatic action on a tool event. When Prettier is configured, the skill suggests auto-format on edit. When ESLint or Ruff is configured, it suggests auto-lint on edit. A TypeScript project gets type-check on edit, and a project with a tests directory gets a hook that runs the related tests. The skill is read-only, so it recommends these hooks without creating them.